Priya maintains a workplace chat integration for two client companies and wants one safe number of requests to hard-code for both. She has noticed that some calls get slowed down sooner than others, and she wonders whether a single ceiling exists.

The team-chat skill in the partner-built Zoom plugin, part of Anthropic's knowledge-work-plugins repository on GitHub, addresses this in its rate-limits reference. A rate limit is a cap on how many requests a service accepts, and the reference says: "Rate limits vary by endpoint and account." An endpoint is the particular API address being called. Priya therefore cannot assume that a limit seen on one Zoom endpoint applies to another, or that her two clients' accounts share the same limit. The reference gives no fixed figure. It lists what to do when throttled: add retries with exponential backoff, batch work where possible, and cache results from list endpoints.